**Q: when a thinking block stops matching the conversation, what can prod do about it? how many choices?**

Two, both set through `prefix_mismatch_behavior` on Claude API models with preserved thinking (Claude Fable 5.2 and Claude Sonnet 5.5, for example). A mismatch happens when your app changes something sent before a thinking block, such as an older message or the tool list.

- `"error"` rejects the request. Pick it when a mismatch could only be a bug and you want a loud failure.
- `"drop_block"` loses the reasoning after the edit point and keeps serving. Treat it as a stopgap.

One firm limit applies: if you have measured a cause of mismatches and not yet fixed it, production must not run `"error"`.